A florist's ordering site has two small services that call the Claude API and share one environment file: an old PHP page that writes bouquet descriptions, and a new Python worker that drafts delivery notes. The file sets `ANTHROPIC_PROFILE=florist`, but nobody created a login with that name on this machine. The Python worker stops with an error, and the PHP page doesn't object to the name.

SDK versions explain the difference. `ANTHROPIC_PROFILE` names a profile, which is a saved login. Current Anthropic SDKs treat a nonexistent profile as an error and do not fall through. The PHP SDK before 1.0 skips it, as does the TypeScript SDK before 1.0, and this page runs a pre-1.0 PHP SDK.

Check the names with `ant profile list`, then correct the variable or create the profile:

```sh
ant auth login --profile florist
```